An analyst-facing spreadsheet assistant on Claude Sonnet 5.5 seems to forget its earlier reasoning in long sessions. Its developer has been guessing at the cause by reading transcripts.

The relevant mechanism is the preserved-thinking prefix check on the Claude API. It recomputes a record of the system prompt, tools and earlier messages from the request, then compares it with each `thinking` block's `signature`. Two names matter here: `prefix_mismatch_behavior` and `input_transformations`. On a mismatch, the setting `"drop_block"` loses the reasoning after the edit point, while `"error"` fails the request. The developer logs `input_transformations` or the 400s to see breaks from the API's own response.

The check's result varies by model. Defaults differ by model and by surface, and an unset field can mean that the check is recorded but not applied, so he sets the value explicitly.